**Offline review job for Managed Agents transcripts**

An offline review job is an optional safeguard for Claude Managed Agents (beta) that you run yourself. The job reads each session's events, so an offline reviewer sees every transcript. The recommended arrangement is to run it on a schedule and have it review each session that went idle or terminated.